**Q: To preview HTML that Claude wrote during an eval, I use `<iframe sandbox="allow-scripts">`. It's sandboxed, so that's safe enough, right?**

Remove the flag. On a custom eval or hillclimb page, model-written HTML appears only in an `<iframe>` whose `sandbox` attribute contains no `allow-` flags at all, and `allow-scripts` is one. Put the HTML in `srcdoc`, escaped like every other attribute value:

```js
// esc is the page's single escape function for text and attributes
const preview = `<iframe sandbox="" srcdoc="${esc(modelHtml)}"></iframe>`;
```

Model-written SVG follows a separate rule: show it only as an `<img>`, never as inline markup. Because the page's recommended Content-Security-Policy sets `img-src data:`, that image is inlined as a `data:` URI.